**Q: We skipped the variance threshold question during Claude for Manufacturing setup. What happens now?**

A default of 15% is recorded, and it is marked as not being your plant's choice. When a plant defers setting the variance flag threshold, which is part of the `### Machining data` section of the config profile, the line reads:

```markdown
- **Variance flag threshold:** 15% - default, not plant-set
```

Every flag raised on that threshold says so too, so anyone reading a variance flag can see that it was triggered by the default figure and not by a number the plant set.